A technically minded paralegal wants to see where a plugin keeps her team's practice details and where its commands are defined, and she wonders whether she must learn a new layout for each practice area.

She does not, because every plugin directory in Anthropic's Claude for Legal repository has the same shape:

```
<plugin>/
  .claude-plugin/plugin.json
  CLAUDE.md
  README.md
  skills/
  agents/
  hooks/
```

`CLAUDE.md` is a template practice profile, filled in by `/<plugin>:cold-start-interview`, and every skill in the plugin reads from that profile. Each skill in `skills/` is a `/<plugin>:<skill>` slash command. The `agents/` folder holds scheduled agents and `hooks/` holds pre- and post-tool hooks, in each case only if the plugin has any.